`/v1/organizations/federation_rules` is the base path of the Claude API's beta organization endpoints for federation rules, which belong to workload identity federation (WIF). Five operations act on the rules themselves: Create, List, Get, Update and Archive Federation Rule. Three more act on a rule's workspaces: Add Federation Rule Workspace, List Federation Rule Workspaces and Remove Federation Rule Workspace. All eight require an OAuth access token with the `org:admin` scope, and none accepts an Admin API key.